An operations manager at a furniture workshop has years of diagrams saved in her MindMeister account. She asks Claude about one of them and realizes she has never linked the two. What makes the connection, and what has to happen first?

The link is the MindMeister MCP server, the component behind the MindMeister plugin in the Claude marketplace. It connects a user's MindMeister workspace to their AI assistant. The connection carries a condition: MindMeister introduces its list of capabilities with the words "Once authorized, your assistant can", so the assistant works with the workspace only after authorization. For the manager, this means adding the plugin through the "Add to Claude" link on its listing and authorizing the assistant. After that, the assistant can build mind maps, search and summarize existing ones, convert documents into maps, run planning frameworks visually, and share or export maps.